# Support thread: "My computer use request fails even with the beta header"

**Developer:** I pointed my form-filling agent at Claude Opus 5.5 on the Claude API. The tool is `computer_20251124`, and I still send the beta header for that version. Every call returns a 400 `invalid_request_error` that starts like this:

```text
'claude-opus-5-5' does not support tool types: computer_20251124.
```

Is my header wrong?

**Reply:** The header isn't the cause. Claude Opus 5.5 on the Claude API doesn't accept that version of the computer use tool, and a version's beta header doesn't change which versions a model takes.

Start by printing the entire message rather than the first sentence. Further along you will find the phrase `Did you mean one of`, followed by the tool types that the model does accept.

From there you have two possible routes:

- **Move to the computer use toolset.** If the model supports it, put `computer_toolset_20260801` where you have `computer_20251124`. The same swap applies to code still on `computer_20250124`. Renaming the type is only the first step, and you also need to make the other changes that the migration from `computer_20251124` requires.
- **Use an earlier tool version.** This works only when one is listed for your combination of model and platform, and there might be none.

**Developer:** Thanks. Will I see this error only for computer use?

**Reply:** No. Any Anthropic-defined tool type that a model doesn't support produces the same message on the Claude API, with the same list of accepted types, so one error handler that logs the full text covers all of them.